The **Breakdown** tab (beta) on the **Analytics** page of the Claude government organization admin portal reports two things: usage and estimated spend. It organizes these figures by member, by product, or by model, and it covers the days that you choose, up to 31 days per range. Estimated spend includes input that was stored or reused through prompt caching.